Two students building a club-membership app share one Neon database. One of them wants to experiment with the data without disturbing her partner's work, and the other still has to set up user sign-in and a way for the app to reach its data.

Both requests fall within what the Neon connector for Claude does. For the experiment, it creates copy-on-write branches intended for isolated work, so the first student can have a branch of her own. For the second student, it provisions Auth and the Data API on the project. Each of them describes the need to Claude in natural language. The tool list includes create_branch and configure_neon_auth. Neon's listing in the Claude marketplace asks users to review and authorize actions every time before they run.